**Q: History on my Claude Code scheduled task says "This didn't run" and something about a limit on tasks at the same time. Do I have to fix the task or dismiss the warning?**

Neither is needed. The warning gives the run's time, followed by "You were at the limit for tasks Claude can work on at the same time." or "Your organization was at its limit for tasks Claude can work on at the same time." The cloud scheduled task needs no change. Click **Run now** later, or wait for the next run.

Warnings like this under **History** begin with "The last run" or "This didn't run", and they clear once a later run starts.